"Look up the current price and email it to the customer" combines two things that Claude cannot accomplish with text alone. The price is fresh data that lies outside its training, and the email is a side effect that Claude can put into words but not carry out. The same holds for reading a database or today's weather, and for writing a file or updating a record. In the Claude API, both the fetching and the acting are done through tool use.